`match` is the object on a Claude Platform Workload Identity Federation (WIF) rule that holds the conditions an issuer's JWT must satisfy before it can mint a token. It can hold a `subject_prefix` together with `claims`. With the value below, GitHub Actions deploys from the main branch of `my-org/my-repo` act as the service account that the rule targets.

```json
{
  "subject_prefix": "repo:my-org/my-repo:ref:refs/heads/main",
  "claims": {"repository_owner": "my-org"}
}
```